Aisha keeps missing hearsay questions while getting the rest of Evidence right. She is tired of practice sets that spread evenly across topics she already knows and wants her next round to lean on the trouble spots.

The `session` skill in the law-student plugin, from Anthropic's claude-for-legal repository, uses past results for this. Before running questions, it loads the student's study plan file if that file exists:

```
~/.claude/plugins/config/claude-for-legal/law-student/study-plan.yaml
```

Inside it, the skill reads `session_history`, the record of earlier sessions, for the subject being studied. It uses that history to weight subtopics toward where the student has been weak. If Aisha has a `study-plan.yaml` whose Evidence history shows her hearsay weakness, her next Evidence session tilts that way. This step depends on the file existing.